# The cleanup path of the crm-autopilot skill

The crm-autopilot skill belongs to Anthropic's Small Business plugin, which is kept in the GitHub repository anthropics/knowledge-work-plugins. Among the skill's reference files is a worked example titled "clean up a stale deal." Its scenario is made up, and it illustrates the skill's cleanup path: a user asks for an audit of one specific HubSpot deal, and the skill surfaces findings and waits for approval.

The example divides the path into six steps.

1. **Identify intent.** The request "Clean up the Acme Q2 Expansion deal." is read as the cleanup path, scoped to one named deal.
2. **Gather context.** The skill pulls the deal record, the email threads from the last 14 days that involve the deal's contacts, and calendar events from the same window.
3. **Resolve.** Because the user named the deal explicitly, no deal resolution is needed. The people found on recent emails and meetings are checked for whether they are on the deal and whether they exist in HubSpot.
4. **Walk the cleanup checklist.** Each field is checked against the gathered emails and meetings.
5. **Approval gate.** The skill stops and waits for the user's reply.
6. **Execute approved items.** The changes that the user accepted are written.

A report of what was written follows the sixth step.

Nothing is written to HubSpot during the checklist step. What that step produces is a numbered review list, in which every item carries one of three marks: "Propose," "Flag only — no change" or "No action." The list closes by asking the user which items to approve; in the example the wording is "Approve items 1, 2, 4, 6 to write? Or specify which ones."